**My agent is built on Claude Managed Agents. Should I work through the Haiku 5.5 checklist about prefill, sampling parameters and so on?**

That checklist is written for a different case. The Claude Haiku 5.5 migration checklist covers code that calls the Messages API, with items such as removing `temperature`, ending `messages` with a user turn and switching `thinking` to `{"type": "adaptive"}`. For an agent on Claude Managed Agents, follow that product's own steps for moving an agent to a new model. If your system has both kinds of integration, split the work: apply the checklist to the Messages API calls, and use the Claude Managed Agents steps for the agent.